Sharing fewer than 10 seed documents, the example templates and briefs offered during setup, triggers a warning in the resulting practice profile. The warning sits just under the written-on date, states how many seed documents were used, and explains that downstream skills still operate but give thinner outputs until more exemplars arrive. It recommends gathering more templates and then running:

```
/cold-start-interview --redo
```

This warning is the `> LIMITED DATA` note written by the `cold-start-interview` skill of the litigation-legal plugin in anthropics/claude-for-legal.